A Claude Enterprise team may need to bill claude.ai project work to a client-matter number or cost center, or to find its most expensive projects. It may instead want figures for just one code or project, or a feed of each project's usage and cost into an internal system. All of these needs point to the same tool: the Usage and Cost Analytics API's beta reports grouped by project and by project tag, the label an organization puts on a project.